Tool calls and function arguments are output tokens, just like the sentences in an explanation. Any setting that governs all of Claude's output tokens therefore reaches them too. This is why an agent on Claude Platform calls tools less often, and more briefly, once its token spending is turned down. The setting responsible is the effort parameter, whose lower levels affect tool use as well as text.